# Memo to channel admins: Claude Tag is now managed by Terraform

Our Claude Enterprise organization has moved Claude Tag configuration (a beta feature of the API) into Terraform. This memo explains what that means for anyone who adjusts Claude's settings by hand or by script.

**Hand edits are temporary for five settings.** A change made in claude.ai or in Slack to `enabled`, `instructions`, `model`, `environment_id` or `guest_policy` lasts only until Terraform next applies. At that point a setting written in the configuration returns to its written value, and a setting the configuration doesn't mention is cleared. Lasting changes belong in the Terraform code, or a setting can be listed in `ignore_changes` so that edits to it are kept after the first apply.

**Habits from the API don't carry over.** People who have scripted against the Claude Tag API know that a request can send one setting and leave the others intact. Terraform treats silence differently: an omitted setting among those five is wiped, and the previous value can't be retrieved. A channel's reply mode, `reply_mode`, is treated differently and stays as it is when the configuration doesn't include it.

**Channels with Slack guests need a second look.** Setting `guest_policy` to `restrict` by hand is not enough if the Terraform configuration leaves `guest_policy` out. The next apply clears it, and Claude may then respond while a guest is present. When adding the setting to code, don't paste the object from an API request, because Terraform expresses `guest_policy` in a different form. The provider's Terraform Registry documentation, under `anthropics/anthropic`, lists the arguments to use.